Guessing at a model ID format is unnecessary when you deploy a commerce agent built from Claude for commerce, Anthropic's open-source blueprint. Neither do you have to hunt for the spot where the Messages API, Claude Agent SDK, or Claude Managed Agents path chooses its platform. A developer pointing the Agent SDK runtime at Microsoft Foundry, for example, can look up both the expected ID format and the platform selection point in the deployment guide at https://github.com/anthropics/commerce-agents.